**One repetitive change across a whole codebase**

Every request handler in Anwar's logistics API has to move to a new set of response helpers. The edit is mechanical but spread over a great many files, and his plan was to work through a spreadsheet of filenames for the rest of the week.

Claude Code's `/batch` command is meant for one big mechanical change across many files. Anwar describes the change in a single line:

```text
/batch migrate every handler to the v2 response helpers
```

The command splits the work into 5 to 30 units and shows him the plan. Once he approves it, each unit gets its own worktree, a separate fresh checkout that keeps its edits from colliding with the others. Each unit then opens a PR or reports what happened, which gives Anwar separate results to review.